Counting tokens feels like a harmless lookup, so the developer of a screenplay-feedback tool gave her length-estimating helper a read-only role. The helper fails with HTTP 403 on its first script.

In Claude Models on Google Cloud (Anthropic managed), each route needs one Google Cloud IAM permission, and the two Messages routes have different ones:

| Route | Permission |
| --- | --- |
| `POST /v1/messages` | `messages.create` |
| `POST /v1/messages/count_tokens` | `messages.countTokens` |

Her helper holds `roles/claude.viewer`, which contains only `get` and `list` permissions on workspace resources. Neither of these two is among them, so a Viewer can't send a message or count tokens. Both permissions are in `roles/claude.user` and `roles/claude.admin`.

She grants the helper `roles/claude.user` on the Google Cloud project. That role brings `messages.create` along with `messages.countTokens`, so the helper becomes able to send messages as well.